Before the sales team at her company installs an add-on that brings meeting transcripts and notes into Claude, Hana, the IT administrator, wants an exact inventory of what it exposes.

The add-on is Krisp, and its page in the Claude Marketplace gives that inventory under the heading "Tools." There are seven entries:

- `date_time`
- `get_multiple_documents`
- `get_user_preferences`
- `list_action_items`
- `list_activities`
- `list_upcoming_meetings`
- `search_meetings`

Hana can sort them by how the names begin. Three start with `list_`, two start with `get_`, one starts with `search_`, and `date_time` stands alone. These seven tools belong to a plugin whose stated purpose, according to the Krisp listing, is to connect meeting history to AI tools so that past decisions, action items and conversation context are easy to find and use. She copies the seven names into her review notes exactly as they are written.